A QA tester, Marguerite, is writing test cases for an Android app where tapping a button should take a sales rep into a video call. She needs to know the order of components involved and what each one is associated with.

The Zoom plugin from Anthropic's knowledge-work-plugins repository offers a reference flow for Zoom Meeting SDK Android apps:

```text
Android UI -> App Meeting Service -> Backend Signature API -> Zoom Meeting SDK
```

Its diagram lists one item beneath each stage. User actions appear under the Android UI, and a session state store appears under the App Meeting Service. Token/role policy sits under the Backend Signature API, while meeting callbacks sit under the Zoom Meeting SDK.

Marguerite can group her cases the same way: taps with the UI, stored session state with the meeting service, token and role rules with the signature API, and callbacks with the SDK.